Anthropic's single-agent-loop-kit sets a rough threshold for tool count after a subagent is folded into the main agent. If the main agent now carries more than about 30 to 50 tool definitions, the kit advises deferring the less common ones behind tool search, so that they are loaded on demand.